A collector that answers `503` to an OpenTelemetry span delivery from the Claude API gets the delivery again later, while one that answers `401` or `404` does not. The difference is that `5xx`, `408` and `429` responses are on the API's retry list and those other two codes are not. Timeouts, invalid addresses, and connection, TLS or DNS failures are on the list too. Even for these cases, the API makes only a limited number of retries.